For an inline agent in Claude Managed Agents (beta), configuration comes from two places. An inline agent is defined by a workflow, the program that an agent writes to run many agents. The workflow supplies its system prompt, its name and its description, and the server assigns a name if the workflow leaves one out. The model comes from the session agent, which is the agent the session runs. The session agent's system prompt is not the one the inline agent uses.